Difficult web pages are handled through automatic render-tier escalation, and the data that comes back is laid out in structured data tables. These two behaviors describe how results are produced and delivered when Claude performs one-off fetches, real-time lookups or live research with a skill named Web Expert. That skill is part of Nimble, the web data toolkit plugin listed in the Claude marketplace.